**Q: If I told the social-content-engine skill that my business had gone quiet on Facebook, I figure it would start writing posts right away. Is that how it goes?**

Drafting comes later, according to the skill's worked example in Anthropic's small-business plugin. Claude first opens the existing content calendar. If none exists, it says so and agrees a posting cadence (how often the business posts) with the owner before drafting anything.

The cadence is sized to what the business can sustain. For Okonkwo Mechanical, the sample four-tech HVAC shop with an office manager, Claude says "three posts a week is realistic and two is comfortable," and suggests starting at two and adding the third once that is sticking. The owner picks two a week for 30 days.